A plugin's `hooks/hooks.json` file is one of three places outside settings files where Claude Code hooks can be defined. Hooks in it are bundled with the plugin and active when the plugin is enabled. Skill frontmatter is the second place, with the hooks defined in the skill file. Subagent frontmatter is the third: those hooks live in the subagent file and apply while that subagent is running. All three locations are shareable.